A growth manager lists his aims for the quarter's feature as "ship the wizard, add tooltips, launch emails." His director replies that these are tasks and asks how anyone would know the work paid off.

The write-spec skill of Anthropic's product-management plugin has guidance for this part of a product requirements document (PRD). According to the skill, a PRD should list 3-5 specific, measurable goals, and each should answer "How will we know this succeeded?" It distinguishes user goals, what users get, from business goals, what the company gets.

Goals should be outcomes, not outputs. The skill's own example is "reduce time to first value by 50%" rather than "build onboarding wizard". By that standard his three items are outputs, and each needs restating as the measurable result it is meant to produce.